**Q: Which names should the fraud-detection state crawl recognize when hunting for a Medicaid policy index?**

`state-policy/CRAWL.md`, the loop instructions for the state Medicaid policy crawl in the fraud-detection skill of Anthropic's healthcare plugin (anthropics/healthcare), lists nine common patterns. Four come with a state code: `eMedNY` (NY), `TMHP` (TX), `Medi-Cal` (CA) and `AHCA` (FL). The other five are given by name alone: `HHSC`, `DMAS`, `MassHealth`, `TennCare` and `AHCCCS`. The list belongs to the step in which Claude web-searches for a state's index URL, where the goal is the state Medicaid agency's own provider-manual or policy-guidelines index rather than a CMS.gov or KFF summary page.